**Questions about Claude SSO, company domains and personal accounts**

*What has to happen before single sign-on (SSO) can be configured for Claude or Claude Console?*
The company's domain must be verified. Verification belongs to the parent organization, the entity that stores SSO settings for the organizations linked to it. Other parent organizations can't claim a domain once it is verified.

*Where is SSO configured?*
In the Authentication section, which holds the primary SSO connection and the policies that apply across multiple joined Claude or Console organizations.

*Can employees be stopped from opening their own accounts with a company address?*
Yes, once the organization's domains are verified. Owners then find **Restrict organization creation** under Security on the Organization and access page. Switching it on blocks users from creating new Claude or Console organizations with any verified domain, and the block covers personal accounts too.

*An employee already has a Pro account on the company domain. Does enabling SSO take it away?*
An employee who is added to the SSO application keeps it. Users with existing Free, Pro, Team, Max or Ultra accounts on the verified domain retain access to those accounts after being added. Users who are not added can still use "Continue with email" while "Require SSO for Claude" is off, but lose access when it is on, although their accounts are not deleted.

*How does an added user move between accounts?*
Clicking the profile icon with their initials in the bottom left corner lets them toggle between the Team or Enterprise account and the earlier one. They may also close the personal account and bring over what can move.